**Q: Does anyone really need top-level arrays from MCP tools? What's the practical case?**

A: The case is integrating existing APIs. Model Context Protocol (MCP) proposal SEP-2106 (created 2026-01-06, Final) points out that many production APIs return arrays directly. The GitHub Events API returns arrays of event objects, the AccuWeather Search API returns arrays of location matches, and a standard REST collection endpoint like `GET /users` returns `[{...}, {...}]`.

Forcing wrapper objects around such responses creates friction for developers connecting those APIs to MCP. Under SEP-2106, a tool can put the array straight into `structuredContent`, its structured result field. The server MUST then also emit a `TextContent` block with the serialized JSON, for pre-SEP clients that may reject non-object values.